Two engineers at a veterinary-clinic scheduling company both use `ant`, the command-line tool for the Claude API. The junior one wonders why her lead can change things across the whole Claude Console organization while her own sign-in only operates in one place.

They signed in differently. A usual `ant auth login` works in a single workspace. An admin sign-in carries the `org:admin` scope, a permission attached to the token, and can make changes across the organization. The lead requested it with the `--admin` flag:

```bash
ant auth login --profile admin --admin
```

Copying the command isn't enough for the junior engineer, because signing in with the `org:admin` scope requires the admin role. The lead also has something to watch: this sign-in makes `admin` the active profile, so clients in his other shells that use the active profile can run as an admin until he switches back.